**Unknowns in agentic coding: the map and the territory**

On July 6, 2026, claude.com published "A field guide to Claude Fable 5: Finding your unknowns," filed under the Claude Code product. Its author described working with the Claude Fable 5 model as an iterative process in which the user discovers unknowns before, during and after implementation.

The term "unknowns" comes from an analogy. The map is the representation of the work that a person hands to Claude: prompts, skills and context. The territory is where the work has to happen, meaning the codebase, the real world and its actual constraints. Unknowns are the difference between the two. When Claude meets one, it has to decide using its best guess of what the user wants, and the more work it does, the more unknowns it might meet.

The author sorts a problem into four parts:

- **Known Knowns** are essentially what the prompt contains.
- **Known Unknowns** are things the user is aware of not having worked out yet.
- **Unknown Knowns** are so obvious that the user would never write them down, though the user would recognize them on sight.
- **Unknown Unknowns** are things not considered at all, including how good the result could be.

The author tied this to a personal observation about the model: "Claude Fable is the first model where I find the quality of the work is bottlenecked by my ability to clarify its unknowns." Planning ahead, the author added, is not always enough. Some unknowns turn up deep in implementation, and others show that the problem should be solved in a different way altogether.